A code-review assistant has a "show reasoning" drawer. With Claude Opus 5.6 behind it, the drawer opens and stays blank, even though the review itself streams in normally.

The cause is the `display` option of the Claude API's `thinking` parameter. On Claude Fable 5/5.1/5.2, Mythos 5/5.1/5.2, Opus 4.7 and later, and Sonnet 5 and later, the default for `display` is omitted, so thinking text comes back empty. Visible summaries of the reasoning are opt-in, through `"display": "summarized"`. In the Python SDK:

```python
with client.messages.stream(
    model="claude-opus-5-6",
    max_tokens=64000,
    thinking={"type": "adaptive", "display": "summarized"},
    messages=[{"role": "user", "content": "Analyze this problem"}]
) as stream:
    for event in stream:
        if event.type == "content_block_delta":
            if event.delta.type == "thinking_delta":
                print(event.delta.thinking, end="", flush=True)
```

The summary arrives in `thinking_delta` events, and the developer writes `event.delta.thinking` into the drawer.